At a five-person startup, Kwame is the only senior engineer. His rule is that no pull request merges without a review, but on busy days some slip through with a quick thumbs-up. He wants every single one examined without anybody having to remember to ask.

GitHub Code Review is the Claude Code option for getting automatic code review on every pull request. It matches both parts of his need: the review happens automatically, and it covers each pull request rather than the ones someone chooses to submit. It is a separate option from the GitHub Actions and GitLab CI/CD integrations, which are Claude Code's best options for automating pull request reviews together with issue triage in CI. Kwame's team is on GitHub and his concern is review coverage, so GitHub Code Review is the feature to pick.